Of 60 eval cases for a Claude-powered theatre box-office bot, six timed out and 45 passed. The developer's dashboard shows 45 out of 60, and she is about to compare it with last round's clean run.

The `/claude-api hillclimb` workflow, which tunes an app against a fixed eval, treats timeouts as harness/infra failures: the harness, the code that runs the cases, broke before there was an output to score. The real fix is to repair the harness. Until that is done, errored cases are excluded from the denominator, so this round reads 45 out of 54. A second group needs its own decision. Some harnesses record an infrastructure failure as a zero instead of an error, leaving markers such as exhausted retries or empty outputs in the transcript. For those scored-in zeros, she should decide the handling rule before comparing any scores between rounds.